After a subagent has been folded into the main agent as a skill, someone still needs to see whether that domain's work holds up. Existing evals that targeted a single subagent can answer this once they are aimed at the main agent, so the Baseline step of Anthropic's single-agent-loop-kit says to keep them as the skill's eval. Tagged groups within a shared set do the same job: each is a subagent's slice, examined on its own post-fold. For datasets lacking a runner, the step builds one only when the dataset would join the main metric.